**Test plan: a progress bar for workflow run phases**

These cases exercise a progress bar built on dynamic workflows in Claude Managed Agents (beta, `managed-agents-2026-04-01`). `workflow_run.created` supplies `phases`, the stages a workflow declares, each with an `id`, `name` and `description`. `workflow_run.phase_started` and `workflow_run.phase_ended` report movement between them.

At present the list holds every phase of the run, and phases execute singly, in list order, at most once each. The API makes no promise of this, so most cases break that pattern deliberately.

1. **Empty list.** `phases` is empty; the bar renders without failing.
2. **Overlap.** Two phases are open together and close in reverse order. Each end must pair with its start through `phase_started_id`, never by position.
3. **Unlisted phase.** A start names a phase absent from `phases`; the bar accepts it and shows the ID.
4. **Skipped phase.** A listed phase never starts and produces no events, yet the run completes. The bar must not hang on it.
5. **Duplicate names.** Two phases share the name "Review". Keyed by `id`, they remain separate rows, since names aren't guaranteed unique.
6. **Failure mid-phase.** The open phase receives `workflow_run.phase_ended`, then `workflow_run.status_ended` arrives with `result.type: "error"`. That order is guaranteed: every started phase ends, ahead of the run's end event. The row must not turn into a success, because phase events show only which phase is open, not whether its work finished.
7. **Archived session.** Neither ending event reaches the stream. The client lists the session's events to find both.
8. **Outcome wording.** `completed` renders as "finished" rather than "passed". `stopped` names no cause, as the event doesn't distinguish the agent stopping the run from session archival. An unknown `result.type` renders as ended some other way.